A language-tutoring app was first written against an OpenAI-style interface and now reaches Claude through the Claude API's OpenAI-compatible endpoint. Its developers want those tutoring calls to show up in their trace viewer, and they would like to read the prompt and answer when a lesson goes wrong.

Claude API tracing, which exports OpenTelemetry spans to a destination the organization adds, has covered this endpoint since December 15, 2026. The request and its span name are:

```
POST /v1/chat/completions
anthropic.chat.completions.create
```

The developers can filter their viewer on `anthropic.chat.completions.create` to find these requests without moving the app to another endpoint.

To see the text, they set the telemetry destination to Full content. A destination with that setting also receives the prompts and responses of these requests. If an existing destination is already set to Full content, the tutoring text goes there too.